**Q: I tried chaining a marketplaces accessor after `plugins()` in the Rust SDK and it doesn't exist. How do I read or update a plugin marketplace?**

Marketplaces hang directly off the organization accessor. In the Anthropic Rust SDK the beta accessor is `client.beta().organization().plugin_marketplaces()`.

For one marketplace, `retrieve(PluginMarketplaceRetrieveParams)` sends `GET /v1/organizations/plugin_marketplaces/{marketplace_id}`, and `update(PluginMarketplaceUpdateParams)` sends `POST` to the same path. Each returns a `BetaPluginMarketplace`. The update is a `POST`, not a `PUT` or `PATCH`.

To list marketplaces, `list(PluginMarketplaceListParams)` sends `GET /v1/organizations/plugin_marketplaces` and returns `Page<BetaPluginMarketplace>`.

```rust
// params: PluginMarketplaceUpdateParams
// returns BetaPluginMarketplace
client.beta().organization().plugin_marketplaces().update(params).await
```